To feel personal, a language-learning app puts the learner's streak count on the first line of its tutor instructions, above thousands of words of fixed grammar notes. The notes never change, but they are processed afresh for every learner.

Claude API prompt caching works as a prefix match. Requests are compared byte for byte from the start, and a difference at any point invalidates everything after it. A streak number at the top therefore discards the unchanged notes below.

Three architectural measures address this. Freeze the system prompt so it is identical on each call. Keep tools in a deterministic order. Place volatile content carefully, after the stable part. In the TypeScript SDK:

```typescript
const response = await client.messages.create({
  model: "claude-opus-5-6",
  max_tokens: 16000,
  system: [
    { type: "text", text: grammarNotes, cache_control: { type: "ephemeral" } },
  ],
  messages: [{ role: "user", content: `Streak: ${streak}. ${question}` }],
});
```